Event planners use a small web tool in which a Claude agent builds seating charts and run-of-show documents. To find out what was produced, the developer has been asking the agent to recite its file names in the last message and then parsing that text, which breaks whenever the wording shifts.

Claude Managed Agents offers a direct way to ask. Files that the agent writes to `/mnt/session/outputs/` during a session can be listed through the Python SDK's `client.beta.files.list`. Pass the session's ID as `scope_id` and include the beta value `managed-agents-2026-04-01` in `betas`.

```python
files = client.beta.files.list(
    scope_id=session.id,
    betas=["managed-agents-2026-04-01"],
)
for f in files.data:
    print(f.id, f.filename, f.downloadable)
```

The entries sit in `files.data`. The list also includes any files mounted into the session, which is why the loop prints `f.downloadable`: entries where it is false are skipped when collecting outputs.